One signature rule is shared by the two certificates that you might supply to an MCP tunnel in Claude Enterprise. An administrator reviewing a private root and a server certificate issued from it should look at how each one is signed, and replace either if its signature is below the floor. For the certificate authority (CA) certificate and for any server certificate that you issue, that floor is SHA-256 or stronger.